Last year, the operations director of an engineering consultancy capped her Claude Enterprise organization's usage credits at $10,000. She assumes the cap will mean the same thing once Anthropic moves the firm from Standard and Premium seats to the usage-based Claude Enterprise seat.

The number carries over, but its scope widens. After the migration, the org-level spend limit applies to all consumption across the organization, not just usage credits. It works as a hard ceiling: when the org-level limit is hit, all users lose access to Claude. For that reason she may want to increase the limit before the migration, especially if it was set as a low cap. After the flip, she can confirm the org-level amount under Organization settings → Usage.